Extended thinking on its own is the best choice in Claude when a user doesn't want to search the web or use integrations (services connected to Claude) and just wants Claude to think harder about the query to figure out the answer. "On its own" means without the research feature, which extended thinking can also be combined with for comprehensive information gathering.